**Q: Do the opportunities and risks in a Common Room account plan come with anything I can act on, or are they just observations?**

A: Each entry is paired with something to do. In the template of the Common Room plugin's `generate-account-plan` command, an opportunity must be backed by a signal and include a specific next step, while a risk must be backed by a signal and include a mitigation. The closing list of prioritized action items gives three details per line: a specific action, a suggested owner and a timeline. The template shows these formats:

```
### Opportunities
1. [Signal-backed opportunity with specific next step]

### Risks
1. [Signal-backed risk with mitigation]

### Prioritized Action Items
1. [Specific action] — [Owner suggestion] — [Timeline]
```